**Q: Zero errors in our batch run on Claude Sonnet 5.6. Can I sign off that our history handling is clean?**

Not on that evidence. Claude Sonnet 5.6 has a prefix check: when a thinking block is sent back, the API verifies that the system prompt, tools and earlier messages are unchanged. A request outside a batch that fails it gets a "bound to a different conversation" 400 error by default. A batch item that fails it behaves differently. By default it returns no error, and the API can drop the failing thinking blocks, so the run looks healthy while your code is still editing earlier turns.

Repeat the test on Claude Sonnet 5.6 outside a batch, where a failure shows up as an error, and sign off from that result.